When no turn succeeds through a gateway named in `ANTHROPIC_BASE_URL`, check whether that gateway is refusing the server-side fallback field or header that comes from your self-hosted Claude Managed Agents server. Such a gateway might reject either one. If that rejection is the cause, the fix is in the server's settings file, where `inference.model_fallback` takes the value `false`.

```yaml
inference:
  model_fallback: false
```